**Q: I spotted something unclear in the docs for Anthropic's PHP SDK. Where do those docs actually live, and how do I get it fixed?**

The documentation for the Anthropic SDK for PHP, whose code is in the GitHub repository anthropics/anthropic-sdk-php, is hosted at platform.claude.com/docs/en/api/sdks/php. That is the full documentation for the library, which gives PHP applications access to the Claude API. To suggest a change to it, the repository's CONTRIBUTING.md asks you to open an issue. So for the unclear passage you found, opening an issue is the documented route for proposing a documentation change.